Every Monday, a regional sales lead stares at hundreds of customer names and cannot tell which ones deserve a call first. Usage numbers exist somewhere in the company's systems, but nobody has time to sort them.

Anthropic account executive Jared Sires faced this with 700 accounts, and one of his first experiments with Claude addressed it, as told in Anthropic's June 5, 2026 article about him. He used Apps Script, Google's lightweight development platform, together with Claude to pull product usage data from internal systems. Claude then ranked his accounts each morning by how fast they were growing. "Each day Claude would give me a brief on who I needed to focus on based on how much they were using," he said. The ranking helped him decide where to spend his outbound time.